**The Claude Code native installer**

The native installer sets up Claude Code with a single command:

```bash
curl -fsSL https://claude.ai/install.sh | bash
```

It bundles its own runtime, so it avoids the Node version problem entirely. That problem arises because Claude Code otherwise requires Node 18 or later, and an older Node leads to "Node version not supported" or a silent crash on launch. The native installer also serves as an alternative to npm when an npm install fails with `EACCES` / permission denied.